A veterinary-clinic software vendor wants a chat message whenever its Claude Managed Agents configuration changes. In testing, some saves produce a webhook and others produce nothing, and the developer suspects dropped deliveries.

The four `*.updated` webhook types have separate triggers:

| `data.type` | Condition |
|---|---|
| `agent.updated` | A new agent version was published |
| `environment.updated` | At least one field of the environment changed |
| `session.updated` | Session properties such as name or configuration changed |
| `deployment.updated` | Deployment properties such as the schedule changed |

Two kinds of save are therefore silent by design. An agent update that creates no new version does not fire `agent.updated`, and an environment update that changes nothing emits no event. A meaningful test publishes a new agent version or alters a real environment field, with the endpoint already subscribed to that type in the Console.